**Our research agent on Claude Managed Agents keeps wandering onto random sites. Is there a real setting for this, or only prompting?**

A real setting exists. In Claude Managed Agents (beta header `managed-agents-2026-04-01`), the built-in tools come from the agent toolset, `agent_toolset_20260401`, and its `configs` array holds an entry per tool. Put a domain list on the `web_search` and `web_fetch` entries to decide which sites they can reach. Those entries can also cap fetched content (`max_content_tokens` on `web_fetch`) and localize search results (`user_location` on `web_search`). In Python, the toolset looks like this:

```python
{
    "type": "agent_toolset_20260401",
    "configs": [
        {"name": "web_search", "allowed_domains": ["arxiv.org"]},
        {"name": "web_fetch", "allowed_domains": ["arxiv.org"]},
    ],
}
```